Dana owns a small online shop that sells handmade ceramics, and she has decided to try advertising inside ChatGPT. She already does much of her planning in Claude and wonders whether she can run the ads from there too.

OpenAI Ads by Markifact covers this need. It is a plugin listed in the Claude marketplace, and it lets users create, manage and report on OpenAI Ads in Claude. OpenAI Ads is the name for ads shown in ChatGPT, so it is the channel that Dana has in mind.

To get it, Dana opens the listing at claude.com/marketplace/plugins/openai-ads-by-markifact and selects "Add to Claude," which opens in a new tab. The plugin's three stated jobs match her plan: creating the ads, managing them afterward, and reporting on them.